"Ask for guidance twice at most," reads the system prompt of a wedding seating-chart generator. Its developer would prefer a limit that the platform enforces on how often the fast model consults the smarter one.

The generator uses the Claude API's advisor tool (beta), in which a lower-cost executor model consults a higher-intelligence advisor model for planning. The optional `max_uses` field on the tool definition caps advisor consultations per request:

```json
{"type": "advisor_20260301", "name": "advisor", "model": "claude-opus-5-5", "max_uses": 2}
```

Code that reads the advice has to handle the case where the cap is exceeded. The `advisor_tool_result` block still appears, but its `content` is this error object:

```json
{"type": "advisor_tool_result_error", "error_code": "max_uses_exceeded"}
```

The count applies to a single request, so it is not a limit on the whole conversation.